**Q: "Allow the request" sounds like it ignores denies. What does that dropdown in Inference hooks really control?**

It governs failures, not verdicts. In Claude Enterprise Inference hooks, **Mode** under **Failure handling** sets what happens while your AI security server is unreachable or its verdicts time out. **Allow the request** is fail open: the request goes on to the model without inspection. **Block the request** is fail closed: inference stops when no verdict can be delivered. With **Enforce verdicts** on, a deny blocks the request under either of those two choices.

The dropdown also lists **Shadow mode**, where a deny blocks nothing. That option is a rollout tool rather than a failure policy.